**Default of `CLAUDE_STREAM_IDLE_TIMEOUT_MS`**

`CLAUDE_STREAM_IDLE_TIMEOUT_MS` defaults to `300000` in Claude Code. At that default, a stream passing through a Claude apps gateway can stay on pings alone, as it does while Claude thinks, for about 12.5 minutes before Claude Code ends it. The 12.5-minute figure holds for upstreams other than `provider: anthropic`. With `provider: anthropic` as a model's only upstream, the same default covers about 20 minutes instead.